"It's all Bedrock, so the name should carry over," says the developer of a furniture-assembly help chat. His Claude Haiku 4.5 setting came from a service using Amazon Bedrock's `bedrock-runtime` endpoint, and the new chat will use the `bedrock-mantle` endpoint.

For Claude models before the 4.6 generation, the two endpoints identify models differently. On `bedrock-runtime`, the ID includes the snapshot date, as in `anthropic.claude-haiku-4-5-20251001-v1:0`, and is called with an inference profile prefix such as `global.` or `us.`. On `bedrock-mantle`, these models are listed by an ID without the date.

He should take the ID from the model table for Amazon Bedrock (`bedrock-mantle`) and leave the old string with the old service. Claude Platform on AWS and Microsoft Foundry also list pre-4.6 models without the date, and each has its own model table showing the ID to use.